**Design note: model choice and retention for an App Attest app**

Our iOS app calls the Claude API from the device and authenticates with App Attest, in which Apple attests each installation and Anthropic issues it an access token. This note records what that means for the models we call and the data Anthropic keeps.

*Available models.* The app may use any Claude model that all customers can access. Models needing special access, for example Claude Mythos models, are out of reach, and so are relaxed safeguards. Anyone can install the app, so an organization's own access through the Cyber Verification Program or a similar arrangement doesn't extend to it.

*Retention.* Claude Opus 5.6 and Claude Fable 5.2 are examples of Covered Models, which require 30-day data retention. For each call to one, Anthropic retains the response and the request, and the request includes any earlier messages it contains. In a chat screen that resends the conversation, the previous turns are therefore retained along with the newest one. If we ship with a Covered Model, we declare this in our App Store privacy details and in our privacy policy.

*Legacy ZDR.* In an organization with legacy zero data retention, the app's calls to Covered Models come back with a 400 error, even where Developer API keys succeed. Enabling 30-day retention on the app's workspace resolves it, and the change also covers Developer API key requests in that workspace.

*Workspace choice.* The app integration, our registration in the Claude Console, is bound to one workspace permanently. Since retention is enabled on that same workspace, we consider its Developer API key traffic before selecting it.